**Q: An older snippet I saved for Claude Managed Agents passes `type:` into every `::with()` call. What's the current PHP way to make `auto` the default permission policy for the agent toolset?**

Your snippet likely targets an SDK release before 1.0.0, which required a `type:` argument on most `::with()` calls. On PHP SDK 1.0.0+, build the policy with an empty `BetaManagedAgentsAutoPolicy::with()` and set it as `permissionPolicy` in the toolset's `defaultConfig`:

```php
use Anthropic\Beta\Agents\BetaManagedAgentsAgentToolset20260401Params;
use Anthropic\Beta\Agents\BetaManagedAgentsAgentToolsetDefaultConfigParams;
use Anthropic\Beta\Agents\BetaManagedAgentsAutoPolicy;

$toolset = BetaManagedAgentsAgentToolset20260401Params::with(
    defaultConfig: BetaManagedAgentsAgentToolsetDefaultConfigParams::with(
        permissionPolicy: BetaManagedAgentsAutoPolicy::with(),
    ),
);
```

Add `$toolset` to the `tools` array of `$client->beta->agents->create()`. Under `auto`, a tool call can pause for your approval, so the loop that reads the session's event stream has to be ready to answer it.